Letting a contact reach a Claude Code assistant over iMessage, and later withdrawing that access, takes one command each in the iMessage plugin. Adding the contact's handle address to the allowlist is done with `/imessage:access allow <handle>`, as in `/imessage:access allow friend@icloud.com`, and taking it out with `/imessage:access remove <handle>`. To check the result, along with the current policy, any pending pairings and the enabled groups, run `/imessage:access` alone.